# How to post scheduled run results to a team chat

A scheduled deployment in Claude Managed Agents starts a session on a schedule. These steps turn its webhooks (beta) into one chat thread per run.

1. **Subscribe** the endpoint to `deployment_run.started`, `deployment_run.succeeded`, `deployment_run.failed`, `deployment.paused` and `deployment.unpaused`.
2. **Key each chat thread on `data.id`.** It is the run ID, and a run's succeeded or failed event repeats the value from its started event.
3. **Word the messages accurately.** Success means the run created its session, not that the agent's task is complete. Failure means no session was created.

```python
MESSAGES = {
    "deployment_run.started": "Run {id} started",
    "deployment_run.succeeded": "Run {id} created its session",
    "deployment_run.failed": "Run {id} created no session",
}

def chat_line(event_type: str, run_id: str) -> str:
    return MESSAGES[event_type].format(id=run_id)
```

4. **Enrich the outcome by fetching the deployment run.** After a failure it holds the error details. After a success it holds `session_id`, which is spelled `sessionId` in Java, `sessionID` in PHP and `SessionID` in C# and Go. Subscribing to session events is the other way to follow the work.
5. **Announce pauses separately.** `deployment.paused` is sent when someone requests a pause, or automatically when a scheduled run fails with an unrecoverable error such as an archived subagent or environment. Recoverable failures, rate limits included, leave the deployment unpaused, so a failed run does not always mean the schedule has stopped. Post `deployment.unpaused` to show that the schedule has resumed.
6. **Tell the channel what is missing.** Manual runs emit no `deployment_run` events, so a run that a colleague starts by hand never opens a thread.